**Q: Someone on my team says resuming turns only works on the biggest Claude models, so our Haiku and Opus 4.8 jobs are out. True?**

That is mistaken. Resumable Messages (beta, header `resumption-2026-10-08`) supports both `claude-haiku-5-5` and `claude-opus-4-8`. The supported list has fourteen models:

- Fable: `claude-fable-5-2`, `claude-fable-5-1`, `claude-fable-5`
- Mythos: `claude-mythos-5-2`, `claude-mythos-5-1`, `claude-mythos-5`
- Opus: `claude-opus-5-6`, `claude-opus-5-5`, `claude-opus-5`, `claude-opus-4-8`
- Sonnet: `claude-sonnet-5-6`, `claude-sonnet-5-5`, `claude-sonnet-5`
- Haiku: `claude-haiku-5-5`

Compare the exact model ID in each job with this list, because support is listed by version and not by family. `claude-haiku-5-5` is the only Haiku entry, and `claude-opus-4-8` is the only Opus entry below version 5.